**Q: I assumed I could put a pattern like `*.md` in a Claude Agent SDK hook matcher so my `PreToolUse` hook only sees Markdown files. It isn't filtering by file. Why?**

For tool events such as `PreToolUse`, the matcher is tested only against the tool name, as in `"Write|Edit"`. File paths and other arguments are never matched. Do the path filtering inside the callback by reading `tool_input.file_path` and returning an empty object for files you want to skip. In TypeScript, cast the input to `PreToolUseHookInput` first:

```typescript
const myHook: HookCallback = async (input, toolUseID, { signal }) => {
  const preInput = input as PreToolUseHookInput;
  const toolInput = preInput.tool_input as Record<string, unknown>;
  const filePath = toolInput?.file_path as string;
  if (!filePath?.endsWith(".md")) return {}; // Skip non-markdown files
  // Process markdown files...
  return {};
};
```